Incoming Zoom webhook events need somewhere to wait while the component that processes them is out of service. The first answer is to buffer them in the queue; behind that sits a dead letter queue (DLQ) for failed messages, combined with a job that replays them. In the Zoom plugin's reference "Distributed Meeting Creation and Event Processing with Fallbacks" (anthropics/knowledge-work-plugins), the fallback matrix files this case under "Webhook processor down".